Hoping to add Claude to his family-tree research tool, a developer starts paging through AWS Marketplace listings for something to subscribe to. He can skip the hunt. Sign-up for Claude Platform on AWS, Anthropic's Claude API platform accessed through an AWS account, starts in the AWS Console, and AWS handles the Marketplace subscription for him.

He opens the **Claude Platform on AWS** service page and clicks **Sign up**. He reviews Anthropic's End User License Agreement, the AWS Privacy Notice and the AWS Customer Agreement, selects the agreement checkbox and clicks **Continue**. A **Sign-up in progress** banner appears for a few minutes, and he should stay on the page until the automatic redirect. Should his organization have a private offer from Anthropic, the Console looks it up and prompts him to accept it in AWS Marketplace.